# How to page through a local session transcript with the Claude Compliance API

The Claude Compliance API returns the transcript of one local session from its "Retrieve local session messages" endpoint.

**1. Request the first page.** Put the session's identifier in the `local_session_id` path parameter. The headers are `anthropic-version` and, optionally, `x-api-key`.

```
GET /v1/compliance/apps/sessions/local/{local_session_id}/messages?limit=500
anthropic-version: <version>
x-api-key: <key>
```

`limit` accepts 1 to 1000 and defaults to 100. With no `order` parameter, the transcript arrives oldest-first (`asc`); `order=desc` puts the newest call first.

**2. Read `data`.** Each entry is an object of type `compliance_local_session_message` with a `created_at` timestamp in RFC 3339, UTC. Entries come in call order. All the messages of one call carry that call's timestamp and follow each other in transcript order, so equal timestamps are normal. A page can end partway through a call's messages, with the rest on the following page.

**3. Fetch the next page.** Copy the response's `next_page` value into `page`:

```
GET /v1/compliance/apps/sessions/local/{local_session_id}/messages?limit=500&page=<next_page value>
```

Handle the token as an opaque string. Do not parse or interpret it, because its format may change without notice.

**4. Finish within 24 hours.** Turns at or before the child organization's retention boundary are withheld, and the first page of a walk pins that boundary. The pinned boundary is honored for 24 hours. A cursor older than that is rejected with an explicit 400, and the remedy is to restart the walk from its first page, which reads under the current boundary.